# Lecture notes: four threads in Claude Platform changes, February to June 2025

**Models arrived and one was deprecated.** February 24, 2025 brought Claude Sonnet 3.7, one model with two ways of responding: near-instant answers, or extended thinking shown step by step. Claude Opus 4 and Claude Sonnet 4 came on May 22, 2025 with extended thinking capabilities. The half-year ended with Anthropic announcing the deprecation of Claude Opus 3 on June 30, 2025.

**Content could be referenced.** From February 27, 2025, URL source blocks in the Messages API pointed to an image or PDF by its URL instead of carrying base64-encoded data. The Files API followed in beta on May 22, 2025. It handled uploaded files, which could then be referenced in the Messages API and in the code execution tool.

**Client libraries matured.** The Java SDK moved from beta to its first stable release on March 31, 2025. The Ruby SDK launched in beta on April 9, 2025 and became stable on May 21, 2025, six weeks later.

**The Claude Console showed more, to more people.** Its Usage page added minute and hour granularity on May 22, 2025, along with rates of 429 (rate limit) errors. On June 23, 2025 users with the Developer role were given the Cost page. That role had previously been able to open Usage but not Cost.

Discussion prompt for students: a Ruby team in mid-April 2025 wanted to send a hosted PDF to Claude Sonnet 3.7. URL source blocks were available, the Files API beta had not launched, and the Ruby SDK was in beta.